After weeks of experimenting, Bartek has customized Claude Code's auto mode so many times that he no longer remembers what he changed. He is about to open his settings file and delete lines by hand.

A single command does this for him. `claude auto-mode reset`, which requires Claude Code v2.1.212 or later, restores the default auto mode configuration by removing the `autoMode` section from the user settings file. It prompts for confirmation before writing, and `-y` or `--yes` skips the prompt:

```bash
claude auto-mode reset --yes
```

The reset has a limit. Rules from managed settings or from the `--settings` flag still apply afterward, so Bartek may still see rules beyond the defaults. He can check the result with `claude auto-mode config`, which shows the built-in rules with his settings applied.